A site reliability engineer has watched AI take over much of her teammates' typing. She wonders whether servers, releases, and customer tickets come next, and what would be left for people to do.

Kris Efland, VP of Engineering at the speech-model company Deepgram, gave his forecast in Anthropic's Deepgram case study: "The future is agents driving not just code authoring but infrastructure, deployment, testing, and support triage, with humans in the loop to defend product integrity as non-negotiable." This is Efland's prediction, and human oversight is a fixed condition of it.

Deepgram's reported practice matched that condition. Every production change carried human sign-off, and every deliverable had one responsible human. In Deephive, the in-house multi-agent support system built with Claude Code, agents drafted internal handoffs and customer replies, but anything sent or changed needed human approval.